To know when to say "you can handle this" versus "loop in [X]," Anthropic's employment-legal plugin needs a name, a role (the GC, a boss, the head of HR), or "I decide myself." That is who receives accommodation denials, borderline classification calls, escalating investigations, terminations carrying discrimination or retaliation risk, and decisions beyond the user's authority. `/termination-review`, `/worker-classification`, `/investigation-open` and all other skills route by it. Claude records it under `## Practice setting` in the plugin config, or in `## Who we are`, after asking in the claude-for-legal repository's cold-start-interview skill.